**Q: Writing error handling for MCP tunnel token rotation on the Admin API. Anything endpoint-specific to catch, and where do I read the code from?**

One specific code is listed for Rotate Tunnel Token (`POST /v1/organizations/tunnels/{tunnel_id}/rotate_token`): `sandbox_egress_restricted`, which comes with HTTP status 403. You find it in the response body as the value of `error.details.error_code`, so check that field when a 403 comes back.

Your handler should also cover the general HTTP errors, because any method of the API can return those as well. As you are investing in this code, remember that the endpoint is deprecated: `/v1/tunnels` on the Claude API supersedes it, and removal follows a migration window.